An office technology lead at a design agency has one free afternoon before her Claude Enterprise planning meeting. She wants training that fits in that window and leaves her with something showing that she completed it.

The Claude Academy course "Deploying Claude Enterprise with Confidence" fits a block of that size. It has 14 lessons and takes about 2.5 hours. It includes 1 quiz and offers a completion badge. The lessons cover the five decisions that shape a Claude Enterprise rollout: Structure & Identity, Access, Governance, Spend, and Visibility. She can set aside roughly two and a half hours, start at Lesson 1, where the work-along companion for recording decisions is introduced, and fill it in lesson by lesson so that she has a rollout plan to keep.